**Risk register: adding a second Claude model to an application**

Only two shapes have been measured in which a pair of Claude models beats a single one. In the *advisor* shape, a cheaper executor model runs the loop and consults a frontier model on hard decisions. In the *orchestrator* shape, a frontier model plans and passes bulk work to cheaper workers. Either is an architecture change, so its validation should be that of an architecture change.

| Risk | Shape | What happens | Control |
|---|---|---|---|
| Consultation collapses | Advisor | Lowering effort, the setting that trades cost for intelligence, can cut consulting from most tasks to almost none. The pair then scores under the executor alone. | Treat the consult rate as the fragile variable and recheck it whenever effort is lowered. |
| The gate is weak | Advisor | The executor is asked to spot hard cases, which demands the judgment it is missing. | Identify a cheap signal that gates the consultation. |
| Score falls | Orchestrator | On work larger than any context window, Anthropic measured about half the cost of the frontier model solo, with a lower score. | Read score and cost per task together. |
| Savings do not carry to harder work | Orchestrator | Routine search cost about half on average and less still at the expensive tail, but the advantage reversed on the harder full set. | Include hard tasks in the evaluation. |
| The cache goes cold | Any design routing one conversation between models | A mid-conversation switch cold-starts the prompt cache. | Change models between conversations. |
| Reasoning is lost | Any design routing one conversation between models | If the new model cannot read the old model's thinking blocks, the conversation proceeds without that reasoning. | Keep each conversation on one model. |